The Elastic plugin for Claude includes these skills: cloud-onboarding, cloud-provisioning, elasticsearch-anomaly-detection, elasticsearch-anomaly-detection-explainer, elasticsearch-cluster-health and elasticsearch-esql. The two names that begin with "cloud" deal with Elastic Cloud organizations and infrastructure. The four that begin with "elasticsearch" deal with anomaly detection jobs, the interpretation of anomaly scores, cluster diagnosis and ES|QL (Elasticsearch Query Language) queries.